The office manager of a design agency looks after three Claude Team plans, one per studio, all under the same company. He would like a single place to run company-wide sign-in and verified domains, and has heard about admin.claude.com.

That address is the console of Claude centralized management, available in beta on Enterprise plans, which a parent organization (the company level) gets by enrolling. His agency can't enroll, because a parent organization whose only child organizations are Team plans is excluded. A child organization is an individual Claude organization under the parent, and a Team plan can be one, but a parent made up of Team plans alone doesn't qualify. A second kind of parent is also unable to enroll: one with a HIPAA-enabled child organization. Listing the company's child organizations shows whether either exclusion applies.